**`permissions.defaultMode` and permission flags in Claude Code background sessions**

`permissions.defaultMode` from settings.json was honored by background sessions launched from `claude agents` starting with Claude Code 2.1.143 (May 15, 2026); previously it had been overridden to auto mode. Two flags changed in the same release. `claude --bg --dangerously-skip-permissions` persisted across retire and wake. `--allow-dangerously-skip-permissions` was preserved by `/bg` and `←`-detach, so the forked worker kept bypass-permissions available in its Shift+Tab cycle.